Hand-written manifests are piling up at an esports tournament platform, where an engineer is trying to let a Claude Managed Agents session reach the bracket-data MCP server inside the company's Kubernetes cluster.

MCP tunnels on Claude Platform cover this: a tunnel routes traffic to MCP servers in a private network without hosting them. The piece that runs inside the network is the tunnel stack, and Anthropic provides a Helm chart for installing it on a Kubernetes cluster. The steps are at `https://platform.claude.com/docs/en/agents-and-tools/mcp-tunnels/deploy-helm`, for both the programmatic-access and manual flows.

Access comes first. The feature is in research preview and must be requested at `https://claude.com/form/mcp-tunnels`. An organization admin then creates the tunnel in the Claude Console. No traffic flows until the stack is running and dialed in with the tunnel token, and a tunnel with no active CA certificate cannot accept connections.